**Stopping Claude Code's auto memory for one project or from the environment**

You may want Claude to stop keeping its own cross-session notes, called auto memory, in a single project only. For that project's local Claude Code sessions, edit the project settings file that those sessions load and add this entry:

```json
{
  "autoMemoryEnabled": false
}
```

If you would rather control the feature without editing a settings file, an environment variable disables it in local sessions too. Set `CLAUDE_CODE_DISABLE_AUTO_MEMORY=1`.